`await foreach` over `client.Messages.Batches.ResultsStreaming(batch.ID)` is how results of the Claude Message Batches API are consumed in the Anthropic C# SDK. The loop yields one item at a time. Each item exposes `CustomID`, the label given to the request when the batch was created, and `Result`, which holds the outcome of that request.

```csharp
await foreach (var item in client.Messages.Batches.ResultsStreaming(batch.ID))
{
    if (item.Result.TryPickErrored(out var failed))
    {
        Console.WriteLine($"{item.CustomID}: {failed.Error.Error.Type.Raw()}");
    }
}
```